**The PubMed Connector for Claude: A Briefing**

The PubMed connector is an entry in the Claude marketplace, found at claude.com/marketplace/plugins/pubmed-connector. Its tagline is "Search biomedical literature from PubMed," and the listing page carries an "Add to Claude" button.

**What it reaches.** Two collections are available through the connector. One is PubMed's set of biomedical citations. The other is the full-text archive of PubMed Central, abbreviated PMC.

**What it does.** According to its listing, the connector can search articles, retrieve metadata and abstracts, find related research, access full-text content, "and more." One of these capabilities comes with a condition: full-text content is accessible only when the article is available in PMC. An article that turns up among PubMed's citations is therefore not guaranteed to be readable in full through the connector.

**Its tools.** The PubMed connector provides seven tools to Claude:

1. `search_articles`
2. `get_article_metadata`
3. `find_related_articles`
4. `lookup_article_by_citation`
5. `convert_article_ids`
6. `get_full_text_article`
7. `get_copyright_status`

Four of the names echo the capabilities that the listing describes in prose. `search_articles` corresponds in wording to searching, `get_article_metadata` to metadata retrieval, `find_related_articles` to finding related research, and `get_full_text_article` to full-text access. The remaining three names, `lookup_article_by_citation`, `convert_article_ids` and `get_copyright_status`, refer to citations, article IDs and copyright status.